Printing every message batch takes a single loop in the Anthropic C# SDK, even when the Claude API splits the list over several pages. The list call returns a page object, and one method on that page yields items one by one while requesting further pages automatically when the loop needs them:

```csharp
var page = await client.Messages.Batches.List();
await foreach (var item in page.Paginate())
{
    Console.WriteLine(item);
}
```

This approach is called auto-pagination. The method behind it, which returns an `IAsyncEnumerable`, is `Paginate`.